Amazon Q in Connect, Amazon Connect's customer service assistant, uses Claude to give human support agents four kinds of help, as listed in Anthropic's case study. It provides real-time AI assistance for handling complex customer inquiries. It searches documentation automatically and surfaces relevant information. It suggests responses based on the customer's context and history, and it recommends actions for the agent to take.